Reviewing one's financial life in one place is the goal that a Claude marketplace listing sets for connecting Claude to a set of financial accounts. By the listing's account, Claude gets real-time access to the data, and the user can see balances for Banking, Credit Card, Pay Later, Invest, and Crypto. Those five account types belong to OnePay, and the integration that covers them is named OnePay as well.